# Checklist: moving a structured outputs integration from Claude Sonnet 5 to a later model

Use this list when a Claude API integration sends a JSON schema (structured outputs) to Claude Sonnet 5 and you plan to adopt a model with a version number above 5.5. The same steps fit any starting model numbered 5.5 or lower, and Claude Mythos Preview.

1. **Make the move explicit.** A request that carries a schema reaches a later model in only two ways: you put that model's name in `model`, or you name it in a `fallbacks` entry for server-side fallback. Neither a model alias nor `fallbacks: "default"` carries the request across, so the switch happens when you choose it.

2. **Revisit property order.** Claude Sonnet 5 writes properties in the order that your schema lists them and can skip an optional one. The order given in Anthropic's general schema rules belongs to the later models, so read it before you switch.

3. **Revisit schema compilation.** The general account of compilation is also written for later models. Its 429 error is the exception: that error applies to every model, so your code should handle it before and after the move.

4. **Retest your stream handling.** Claude Sonnet 5 streams structured outputs in smaller pieces than later models do. The guidance on streaming structured outputs, and the note on citations with web search, become relevant only once you are on a model later than Claude 5.5.

5. **Reconsider cut-off JSON.** Three troubleshooting notes start to apply after the move: leaving room for twice the output, output that the response doesn't return, and stopping before the limit. None of the three describes Claude Sonnet 5.